A fitness-coaching app's handler receives word from Anthropic that an encryption key is healthy again and immediately marks the incident closed. The developer wonders whether she should confirm first, and how.

She should. For both encryption key events from organization webhooks (beta, Claude API), `external_key.failed` and `external_key.recovered`, the order is the same. The handler first returns a `2xx` response. After that, it validates the customer-managed key, which the Admin API calls an external key:

```http
POST /v1/organizations/external_keys/ekey_011CZkZFr7KpXc4nMgSvQh3w/validate
```

The ID in the path is the event's `data.id`, not the top-level `whe_` event ID. The request takes an Admin API key or an access token with the `org:admin` scope. The response's `status` decides the next step, and even `success` needs a per-workspace check, since validation tests one workspace at most.